**My system prompt for Claude on Amazon Bedrock is pretty long and never changes. Where does the caching marker go, given that it isn't a normal message?**

It goes in the `system` list, right after the system text. The marker is called a cache point, and it tells Claude to cache the work done on everything before it. In Python:

```python
system = [
  {"text": "You are a senior software..."},
  {"cachePoint": {"type": "default"}}
]
```

A system prompt that stays fixed is one of the most valuable things to cache, since prompt caching reuses work only when the content before the cache point is completely identical between requests. Check the length too: the content ahead of the cache point needs to total at least 1024 tokens, or Claude won't cache it.